A community theater manager doubts that a shorter list of funders brings in real money, especially when nobody on the list knows her organization. She wants an example with numbers.

The prototype behind Kindora supplies one. Justin Steele, who later co-founded Kindora, used Claude Sonnet to write the code for a Python prototype. According to Anthropic's case study, it eliminated 90% of 3,000 funder matches as poor fits and narrowed the list to about 75 worth pursuing.

Steele and his wife Sally, co-founder of their nonprofit Outdoorithm Collective, applied to every one. They landed eight grants totaling $100,000 in the first year, most through cold outreach. The money funded the nature trips that families were already waiting for. These results came from Steele's own nonprofit using the prototype, before Kindora existed as a product.